When deciding how the Claude API should summarize older turns on the server, a developer has two beta options, each with a separate beta header. One runs when the application requests it, and the other runs when input tokens reach a trigger. The default recommendation is the first, called compaction on demand, anywhere it is offered, and it handles more of the common use cases. The second is named compaction at a token threshold.